**We use Google Vertex AI. I figure I can still run `/install-github-app` to set up Claude Code Action like everyone else, correct?**

No, that quickstart isn't available to you. The `/install-github-app` command, run from `claude` in the terminal, sets up Claude Code Action only for direct Anthropic API users. Teams on Google Vertex AI, AWS Bedrock or Microsoft Foundry are directed to the setup instructions in docs/cloud-providers.md in the anthropics/claude-code-action repository. Vertex AI remains a supported authentication method for the action. What differs for these three providers is the setup path.